A policy researcher wants to hand Claude a long job: gather material, analyze it, and draft a briefing while she attends meetings. On her older laptop she can see the option in Claude Desktop, yet the work never runs.

The feature is Cowork. In Claude for Government it is controlled by **Cowork in Claude Desktop**, under **Product availability** on the **Config** page in the admin portal. The setting is on by default and lets members give Claude longer tasks, such as research, analysis, and drafting documents, which it works through on its own. Without it, members cannot continue their Cowork tasks.

Her symptom fits an old app with the setting off: Claude Desktop versions earlier than 1.30096.1 can still show Cowork while it is off, but they do not run its tasks. She should ask her tenant administrator or organization owner to check the setting.